**Q: Looking at prices.csv from the S&P Global earnings preview skill, the last column repeats the same long string on every line. That's intentional, isn't it?**

Yes, it is intentional. The CSV files written by the earnings-preview-single skill in the S&P Global plugin (anthropics/financial-services repository) carry a `source` column that records the exact MCP function call that produced the data. In `prices.csv` the value is identical for all rows from a single call, and the skill still has Claude write it on every row so that it is always available. The subject company's prices are written first, followed by each competitor's as they are fetched. The skill's example rows show the pattern:

```
ticker,date,close,source
D,2025-02-19,55.67,get_prices_from_identifiers(identifier='D',periodicity='day')
D,2025-02-20,55.82,get_prices_from_identifiers(identifier='D',periodicity='day')
```